**Does limiting manual changes freeze the read-only list too, or just the write list?**

*I'm fairly new to administering Claude Tag and assumed at least one of them would be frozen.*

Neither list is frozen. Each Claude Tag Bundle has two lists of GitHub repositories: a write access list, which includes reading, and a read-only list. People can edit both in claude.ai even when you limit manual changes, because the lists can't be locked. If someone edits a list in claude.ai and your system also updates it through the Claude Tag API, the later of the two changes wins. To see what a Bundle's lists hold right now, read them again; one request returns both. That API is in beta and open to Claude Enterprise organizations only.